A plant controller wants to know whether this week is really better than last, and distrusts charts where a day with no data drops the line to nothing.

The Trend panel of the Operations Command Center dashboard, built by the morning-plant-pulse skill in Anthropic's Claude for Manufacturing plugin, shows OEE and its three components, output against plan, and downtime minutes for the last 14 and 30 days, plus week-over-week movers. All of it comes from stored day records, one per production day. A day with no data appears as a gap, never a zero.

On a first run there are no stored records, so the skill back-fills the days that the exports fully cover. If there is nothing to back-fill, the panel says there is no history yet, and week-over-week is skipped rather than shown empty.